"Auto (match terminal)" became the preselected theme in Claude Code's first-run setup in version 2.1.326, released November 16, 2026. It took the place of Dark mode, which first-run setup had preselected before. A person going through setup for the first time on that version found "Auto (match terminal)" already selected.